`between_tools` is the thinking type that turns off up-front thinking on Claude Sonnet 5.5. It is used at `high` effort or below, and it takes the place of `"disabled"`:

```json
{"thinking": {"type": "between_tools"}}
```

This difference is one of the ways that code written for Claude Sonnet 5 can break after a switch to Claude Sonnet 5.5.